Reading an organization's daily artifact-creation numbers through the Claude API depends on holding an API key whose scopes include `read:analytics`. With such a key stored in `ANTHROPIC_API_KEY`, a curl call to Get Artifact Activity (`GET /v1/organizations/analytics/artifacts`) presents it as a bearer token. The header that carries the credential is `Authorization`, written on the curl command line like this:

```bash
-H "Authorization: Bearer $ANTHROPIC_API_KEY"
```